A game studio runs a bug-triage agent on Claude Managed Agents, saved with `{"id": "claude-opus-5-6", "effort": "high"}`. To compare models, a developer starts one session (a single stateful interaction with the agent) on `claude-opus-5-5` by overriding `model` at session creation with just `{"id": "claude-opus-5-5"}`. He assumes both runs share the same effort level, which would make the comparison even.

They may not. A per-session `model` override replaces the agent's `model` object in full, so the agent's own `effort` is not carried over. An override with no `effort` runs at the default effort level of the model that it names, here the default of `claude-opus-5-5`.

Running the session at a specific level means stating that level inside the override's `model` object:

```json
{"id": "claude-opus-5-5", "effort": "high"}
```

The level has to be one that the model supports; otherwise the request returns a 400 error.